**Troubleshooting the end-to-end evaluation in the Claude Cookbook RAG guide**

This entry concerns the Retrieval Augmented Generation (RAG) guide published July 2, 2024, in which a judge model grades generated answers against reference answers. The recorded run used Claude 3 Haiku to generate and Claude 3.5 Sonnet to judge.

**Symptom: the run seems slow.**
The evaluations mirror a production system and take a while. In the recorded 100-question run, the progress bar read 89/100 after about 9.5 minutes, roughly 6 to 7 seconds per question. Running everything in full may trigger rate limits, depending on usage tier. To conserve tokens, consider skipping the full end-to-end evaluation.

**Symptom: a much longer answer was marked correct.**
Check whether the reference points are all present, since Claude 3.5 Sonnet accepted expansions that kept them. Three recorded cases show this:

- A reference, written for older models, said that a specific role such as General Counsel improves Claude's contract analysis by helping it spot critical legal issues and risks it could overlook. A version with more examples passed.
- A reference said that pretrained LLMs are trained on raw text to predict the next word and require more prompt engineering, whereas additional RLHF training makes Claude more helpful, honest, capable and better at following instructions directly. A more structured version passed.
- A reference recommended retry logic, thorough staging and testing, load testing, error handling and logging, a gradual rollout, documentation and training, and monitoring and alerting. A version with implementation details passed.

**Symptom: scores differ from the recorded ones.**
Different absolute values are expected when the evaluation is re-run on current models.